**The worklist in the support-desk as-tool plan**

The worklist is the ordered list of changes in the single-agent-loop-kit's support-desk as-tool plan, with one line per change. Merges come first, folds second and as-tool changes last, and inside each group the highest traffic goes first. Each change runs as a numbered variant and is compared with the last variant that was kept. A reverted variant keeps its number and is skipped. Numbers are handed out in the order the changes are actually made, so each is filled in when its change starts.